Before her first call with Anthropic, the technical founder of a grant-proposal writing tool wants one agenda that covers everything she can't settle alone about offering safeguards to nonprofits. The tool runs on Claude Platform on AWS.

For Enterprise Frontier Safeguards (EFS) on that platform and on Claude Models on Google Cloud (Anthropic managed), the Anthropic account team handles these items:

* Confirming that the organization can offer EFS to customers, which must happen before the remaining setup starts.
* Providing those remaining setup steps after an admin accepts the terms.
* EFS for her own team's work in an internal organization, instead of the Verification Portal.
* One user profile for the whole application, raised before any user profiles are created.
* Steps for a customer's own bucket and key, requested before the customer creates anything.
* Sending the eligibility list file, as an alternative to the API download.